An `mcp_toolset` gives a Claude Managed Agents agent access to the tools of one connected MCP server, and its permission policy starts out as `always_ask`. Each MCP tool call therefore waits until the client approves it. The policy can be changed to `auto`, under which the server evaluates each call and runs, denies or pauses it. That cuts the number of approvals, but it also lets calls reach a third-party service with no one reviewing them. Keep `always_ask` unless the user asks for fewer approvals.